**More than a spinner**

Editors at a publishing house start bulk translations through an assistant connected to Jonas's Model Context Protocol (MCP) server. They see a spinner for ten minutes and message him asking whether anything is happening.

The MCP Tasks extension in SEP-2663 (created 2026-04-27) gives the `Task` object, the record clients poll for ongoing work, an optional `statusMessage` string describing the current state. It can accompany any status. The proposal's non-normative examples are progress for `working`, the blocked work for `input_required`, reasons for `cancelled`, summaries for `completed`, and error details for `failed`.

Jonas might set `"statusMessage": "Translated 12 of 40 chapters"` while the status is `working`. The message MAY be exposed to the end user or the model, so he writes it in plain language. SEP-2663 is Final and historical; the current MCP specification is authoritative.